**`cmek_key_disabled`, `cmek_key_network_blocked`, `unsupported_charset`**

These three error codes come from Create Plugin Version, the Plugins API endpoint at `POST /v1/organizations/plugins/{plugin_id}/versions` that adds a version to an organization-owned Plugin. All three carry HTTP status 400, and each is delivered as the value of `error.details.error_code` in the response body. The Plugins API is limited to Claude Enterprise organizations. It is not offered to Claude Platform (Claude Console) organizations or to organizations with HIPAA readiness enabled.